`anthropic[aws]` replaces `anthropic[bedrock]` in a Python project that migrates from Amazon Bedrock to Claude Platform on AWS. The client to use with it is `AnthropicAWS`, which is specific to the platform and in beta.

```python
from anthropic import AnthropicAWS

client = AnthropicAWS()
```

It takes over from `AnthropicBedrockMantle` in `bedrock-mantle` integrations, and from `AnthropicBedrock` or the Bedrock SDK in `bedrock-runtime` integrations.